Claude Code versions before v2.1.211 had a login problem tied to sleep. Parallel sessions on one machine share a saved login, and waking the machine could cause two of those sessions to renew it with the same token. That revoked the saved login, and every open session then prompted the user to log in again at once.